**Our ZDR terms with Anthropic cover a model, so it's automatically usable with zero retention in our Bedrock account, right?**

Not necessarily. AWS's program might not include every model that your terms cover, so check each one. Send the request under "Check a model's effective mode and allowed modes" in AWS's data retention guide, which only the `bedrock-mantle` endpoint has. Then read `allowed_modes` in the result. When `none` is among the values, your Amazon Bedrock account can use that model with zero data retention (ZDR). When it's absent, keep the retention mode as it is and contact your Anthropic account team. Run the check in each AWS region you use. Claude Fable is handled differently: if the account or project serves it, don't change the mode, and contact the account team.